General direction and multishot examples are two prompting techniques that improve reasoning in current Claude models, including Claude 4.6 and later and Claude Haiku 4.5. General direction means writing something like "think thoroughly" in place of a prescriptive list of steps, because Claude's own reasoning frequently exceeds what a human would prescribe. Multishot examples are several worked cases included in the prompt. Each one is laid out as a problem, the method to apply, and the expected answer, and they shape how Claude approaches similar problems in its thinking blocks.